Trying a better-scoped key changes the error but not the outcome in this setup: a linked Claude Console organization has Enterprise Frontier Safeguards, and its parent's Compliance API is off. Ask for projects with a Console Admin API key and the answer is a 403, since that key can't carry the required scopes. The same applies to users, groups, roles, chats, and files. Repeat the request with a key that has the correct scopes and the answer becomes the 400 error "Compliance API not enabled".